**Q: We run long cached prompts. In my experience, switching models means paying for a fresh cache write. Does a fallback from Claude Fable 5 to Opus 4.8 hit us with that?**

No, provided the fallback billing applies. Switching to another model is normally billed as a cache write, at 1.25× the base input-token cost with the 5-minute TTL or 2× with the 60-minute TTL. On a Claude Fable 5 to Claude Opus 4.8 fallback, the Opus input tokens are instead billed as a cache read, as if already cached, which for these Opus 4.8 tokens is 10% of the base input-token price. Server-side fallback applies this automatically. Without server-side fallback, you must redeem the fallback credit token returned with the blocked request.